Before enriching contacts or exporting a search through the FullEnrich plugin in Claude, a user may want to know how many credits remain in the FullEnrich account, since those actions consume credits. The plugin has a tool for that check, and what comes back is the balance alone. No estimate of the planned action's cost is included in the answer. The tool is named `get_credits`.